**`fine-grained-tool-streaming-2025-05-14` and `context-1m-2025-08-07` in the Anthropic TypeScript SDK**

`fine-grained-tool-streaming-2025-05-14` gained client support in version 0.54.0 of the Anthropic TypeScript SDK, which was released on 2025-06-11. `context-1m-2025-08-07` was added to the SDK's betas in version 0.60.0, released on 2025-08-13. In both cases the date inside the identifier is earlier than the date of the SDK release that added it.